`client.organization.federation` is the prefix that Anthropic's Python and TypeScript SDKs share for two Workload Identity Federation (WIF) resources in the Admin API. Adding `.issuers` reaches the registered OIDC identity providers, and adding `.rules` reaches the rules that bind an issuer to a service account. Service accounts sit directly under `client.organization`, with a spelling that depends on the language.

```
Python, TypeScript:  client.organization.federation.issuers
Python, TypeScript:  client.organization.federation.rules
Python:              client.organization.service_accounts
TypeScript:          client.organization.serviceAccounts
```